`claude_chat_deleted` is an activity type in the Claude Compliance API's Activity Feed that names a deleted chat, but it is not recorded for every removal. If the organization's retention policy deletes the chat, the feed contains no such activity. Its absence is therefore no proof that a chat still exists. This matters when reconciling a 404 on a chat, or on a file, generated file or artifact that came from one.